**Message threads are in my latency plan, along with a change that threads exclude. Can the "everything on" run include both?**

They have to stay apart. In a measured latency search for a Claude API workload, a combination is a set of changes switched on together, and changes that can't run together never share one. They go into alternative combinations instead. Message threads, which stop the conversation from being re-sent, are an example: a thread excludes certain other changes. Build one combination that has the message thread and leaves out what it excludes, and another that has the excluded change and no thread. Both then run on each model, effort and thinking configuration carried forward, and their results sit in the same table for comparison.